**Why a CLI sign-in might not be the credential in use**

A developer signs in with Anthropic's `ant` CLI and expects SDK code calling the Claude API to run under that sign-in. Normally it does, since the credentials from `ant auth login` are used automatically by the SDK and the CLI alike. That holds only while a particular environment variable is unset. If an earlier `export` in the shell defined an API key, the thing to check is `ANTHROPIC_API_KEY`.